Extended thinking under Chat and Cowork unified, the setting that brings Cowork's features into claude.ai chat, is counted only on the chat side of the List User Activity data. A message attributed to Cowork session activity goes into `sessions.message_count` and is left out of the thinking tally, and `sessions` has no equivalent thinking field. The number that Claude Enterprise organizations can read, using an API key with the `read:analytics` scope on `GET /v1/organizations/analytics/users`, is `chat_cowork_unified_metrics.chat.thinking_message_count`.